# Worked example: a contributor's watch in Claude Code

Priya contributes to a GitHub project where she can't push to the repository that her pull request goes to. She has opened the pull request herself and wants a watch, which is Claude's ongoing work on a pull request after `/ship`'s review or after `/steward` is typed.

Her first `/steward` ends with `this gh is too old for a watch`. A GitHub watch depends on a signed-in `gh` together with `git commit` and `git push`, so she updates the GitHub CLI to a release at 2.63 or later and types `/steward` again. Nobody has commented yet, and the watch starts.

Later she wants to know whether it's still running. She waits until Claude is idle and types `/tasks` in her terminal session, which is the way to check.

That afternoon a maintainer leaves a review, and the watch ends. Two conditions now hold together: Priya can't push to the target repository, and another person has commented or reviewed. On GitHub, that pair ends a running watch and keeps a new one from starting. After any watch ends, the line that starts `Stopped watching` gives the reason after "because", and some of these lines also give a command for starting again. In her situation no watch can start, but `/ship` can still review her change.

Her teammate Marco checks out her branch and tries from his machine. He gets no watch either, because on GitHub no watch can start on a pull request that someone else opened. Even on his own pull requests, his native Windows setup would need Git for Windows installed and Claude Code v2.1.339 or later. Without those, `/ship` could review his change, but no watch would follow.